**Does `ant apply` really take Markdown?**

*Someone told me the first agent on self-hosted Claude Managed Agents is a `.md` file. Sounds odd. What does it look like, and how does it become an agent?*

They're right. The quickstart's agent is a Markdown file whose frontmatter (the block between the `---` lines) sets the name, the model `claude-opus-5-6` and the tools, followed by a one-line body. Save this as `quickstart-agent.md`:

```markdown
---
name: Quickstart agent
model: claude-opus-5-6
tools:
  - type: agent_toolset_20260401
---

You are a helpful assistant.
```

Then create the agent from the terminal where the `ant` CLI's `ANTHROPIC_BASE_URL` and `ANTHROPIC_API_KEY` point at your server:

```bash
ant apply --yes quickstart-agent.md
```

Be aware that an agent defined this way runs its built-in tools without asking you first.